The findings draft that Claude Cowork produced for Yuki, a service designer at a museum, covers the visitor interviews well but doesn't read like her team's reports. She has been reordering headings by hand and then rereading every line, because she can't tell which claims are shaky.

Two small practices improve the draft. For structure and tone, Yuki drops an example she likes, such as an earlier report, into the working folder, which is the folder that Claude reads transcripts from and writes the findings doc to. Claude then matches her structure and voice.

For the review, she adds one phrase to her synthesis prompt:

```
flag anything you're not confident about
```

The flags show her where to look first when she reviews the draft.